**Q: I've had WSL 1 set up for years and Git for Windows is installed. That should be enough to run Claude Code Desktop sessions inside WSL, right?**

Neither piece qualifies. A WSL session, meaning a Code tab session that Claude Code Desktop runs inside a Linux distribution on Windows, has three requirements:

- Windows 10 or 11 with WSL 2. WSL 1 isn't supported.
- One or more installed distributions, such as Ubuntu.
- `git` installed inside the distribution.

The last item matters for you because the session's git executes within the distribution, not on Windows. Move to WSL 2, confirm that you have a distribution installed, and install `git` in it before starting the session.